Input tokens and output tokens get separate rate limit reporting in Claude API responses, with three values each: the maximum within any rate limit period, the amount left (rounded to the nearest thousand), and the RFC 3339 time of full replenishment. For input, those values are in `anthropic-ratelimit-input-tokens-limit`, `anthropic-ratelimit-input-tokens-remaining` and `anthropic-ratelimit-input-tokens-reset`. For output, read `anthropic-ratelimit-output-tokens-limit`, `anthropic-ratelimit-output-tokens-remaining` and `anthropic-ratelimit-output-tokens-reset`.